**A colleague told me that monitoring Claude means building our own connector from scratch. Aren't there ready-made ones?**

There are. Security and compliance platforms have built integrations on the Claude Compliance API, so teams can monitor Claude activity in tools they already use. Five examples:

- Willow governs AI agents with identities, permissioned access, and an audit trail.
- WithWings detects drift between an agent's intent and behavior in Claude Enterprise.
- Wiz discovers AI projects, models, and users.
- Zenity inventories Claude agents, MCP servers, connected resources, and non-human identities.
- Zscaler applies Data Security and DLP (data loss prevention) workflows to Claude data.

The API is available to Claude Enterprise plans and Claude Platform customers. In Claude Enterprise, only the Primary Owner can enable it.